After a timetable change, a deputy head has reordered the units in an English curriculum. She now has a draft sequence and needs to know whether the new order still holds together before it goes to teachers.

Among the items in the Oak National Academy plugin for Claude is `sequencing-auditor`, which audits a draft curriculum sequence. Its audit uses two references. The first is Oak's thread-graph of coherently sequenced units, which her reordered draft is compared against. The second is the prior knowledge statements that each unit records.

Her question concerns coherence of order and what pupils need beforehand, so both references bear on it. The item is meant for requests to audit or sanity-check a sequence, which means she can give Claude the draft and ask for an audit once the plugin is added.